Claude Opus 5.5 does not need its instructions repeated when it diagnoses a misconception and builds lessons around it. In this kind of learning session in Claude, you describe a concept you are stuck on, and the model finds where your reasoning breaks before producing study materials. List your requirements once, in the opening message. Later reminders that begin "and remember to..." are unnecessary. If your first prompt asks for an explanation you could redo with different numbers, that request can stand without being restated on each turn.